**Questions and answers: the limits of clinical-note-extract**

The clinical-note-extract skill belongs to the healthcare plugin in Anthropic's GitHub repository anthropics/healthcare. It takes clinical notes and a schema of variables and returns one record per note. Its reference file `failure-modes.md` states what the skill leaves to others.

*Does the skill decide whether a patient is eligible for something?*
It does not. Eligibility logic is a form of reasoning over extracted values, and the file assigns that work to a downstream skill. The same holds for causality and for temporality across notes.

*Two notes give different values for the same variable. Which one does the skill keep?*
Cross-note reconciliation is outside its scope. The caller reconciles notes that disagree about a value.

*Can the skill recover information from a poor scan?*
Scanned-document quality is not something it solves. When the input is a low-quality scan, the extraction can be no better than the OCR, the optical character recognition that turned the scan into text.

*What should happen to text that cannot be read?*
The illegible span should be flagged with a null reason:

```
null_reason: "mentioned_unclear"
```

*May an extraction rule be loosened for a particular use case?*
`failure-modes.md` calls itself the evidence catalog to read when making that decision. Its short answer is that a rule usually cannot be relaxed.